# How to move a Claude API telemetry destination to a new host

A telemetry destination is the OTLP/HTTP endpoint to which the Claude API exports OpenTelemetry spans, along with the headers sent on each delivery. Pointing one at a new server takes a single update request, provided that the request carries everything tied to the old host.

1. **Set `endpoint_url`.** This is the new base URL. It can be up to 2048 characters long and follows the same rules as when a destination is created.
2. **Send the headers for the new endpoint.** A different hostname or port first removes every registered header, so the new ones belong in the same request. If only the path changes, the headers stay and this step is unnecessary.
3. **Handle `traces.endpoint_url`.** When the destination has one, a hostname or port change must also set it, either to a URL with the new hostname and port or to `null`.
4. **Post the update** with the destination's `tdst_...` ID in `$DESTINATION_ID`. The JSON body needs at least one field.

```bash
curl https://api.anthropic.com/v1/organizations/telemetry_destinations/$DESTINATION_ID \
    -H 'Content-Type: application/json' \
    -H 'anthropic-version: 2026-10-21' \
    -H "Authorization: Bearer $ANTHROPIC_API_KEY" \
    -d '{
      "endpoint_url": "https://otel-new.example.com",
      "headers": {"x-collector-token": "new-token"},
      "traces": {"endpoint_url": null}
    }'
```

The `headers` map is merged into the destination's headers by name, and names compare case-insensitively. A string sets or replaces a header, `null` removes one, and headers left out of the map don't change. Any request that sets a header value must include `endpoint_url`. A move meets that rule already, and other updates can meet it by sending the current URL.